**During an MCP tunnel leak check in Claude Enterprise, we think one certificate is a leftover CA of ours, but nobody saved its fingerprint. Should the Owner revoke it?**

An unrecorded certificate authority (CA), old or new, accounts for one certificate only if all three conditions hold:

* A leftover-CA case applies: a failed or unfinished replacement or lost CA whose old certificate might still be served; a once-connected install printing nothing or a fingerprint absent from **Certificates**; or a return to the old CA.
* A running proxy might still serve that CA.
* You have no record of its fingerprint.

When all three are true, the Owner revokes no certificate on the tunnel, contacts your Anthropic account team, and still checks the tokens.